Freelance translator Oleg has two task trackers connected to Claude, one for his agency work and one for private clients. He types "Show my open tasks", and the board he was expecting doesn't appear in the chat.

Both trackers could answer that request. When more than one connector could answer, Oleg should name the service he wants in his message, or turn the other connectors off in the **+** menu of the message box.

A similar routine applies whenever the app of an interactive connector, a connector that displays its service's app inside the conversation, fails to appear. He checks that the connector is on in the **+** menu, then asks again and names the service. The Help Center's "The interface isn't appearing" has more to try. This applies in claude.ai, the Claude desktop app, and Claude for iOS and Android.